Shipping a local MCP server normally raises a practical problem: the recipient may not have Node, Python or a build toolchain installed. One answer is to put the runtime inside the package, so that installation is one file and nothing else has to be set up beforehand. That packaged form is called MCPB, and Anthropic's mcp-server-dev plugin, through its build-mcpb skill, names it the sanctioned route for distributing servers that run locally.